Enabling the Agent Platform API (`aiplatform.googleapis.com`) on a Google Cloud project is the service requirement for Claude Models on Google Cloud (Google managed), an offering used without any Anthropic organization. By contrast, a project that has a new Anthropic organization of its own is set up for Claude Models on Google Cloud (Anthropic managed), where Anthropic operates the Claude API.